# Encryption key errors after a rollback or restore of self-hosted Claude Managed Agents

Two log messages point to an encryption key mismatch when an older release of self-hosted Claude Managed Agents starts. Each has its own repair.

**`sealed under a different encryption key`.** The old server lacks keys from your encryption key rotation. Supply them and start the server again. On Kubernetes the variables go in the `cma-server-keys` Secret; on Docker Compose they go in the old `.env`.

| Variable | Redeploy | Restore |
|---|---|---|
| `CMA_STORE__CREDENTIALS_ENCRYPTION_KEY` | Newest key | Newest key |
| `CMA_STORE__CREDENTIALS_ENCRYPTION_KEYS_RETIRING` | The new release's value, if it has one | The key the server had when you took the backup |

**`no encryption key is configured` (Docker Compose log).** The old release is missing the key that you added during the upgrade. Copying the key is not enough, because a server that has a key can't use unencrypted secrets, so any leftovers must be encrypted too.

1. Copy the `CMA_STORE__CREDENTIALS_ENCRYPTION_KEY` line out of the new `.env` into the old `.env`.
2. Run `docker compose down` in the old Compose directory.
3. Move to the new Compose directory, start the server, and encrypt the secrets with `reseal`:

```bash
docker compose up --build -d cma-server
docker compose exec cma-server sh -ec '
  case "$(uname -m)" in x86_64) plat=linux_amd64 ;; aarch64) plat=linux_arm64 ;; esac
  exec "/opt/cma-server/bin/$plat/cma-server" reseal -config /etc/cma-server/config.yaml'
```

4. Redeploy the old release.